**Questions from a first MCP tunnel deployment**

These answers cover MCP tunnels on Claude Platform, which are in research preview. Two components appear below: cloudflared, which connects outbound to the tunnel edge, and the proxy, which is the receiving end of the inner TLS connection from Anthropic.

**My tunnel isn't coming up. Which logs do I open?**
Start with cloudflared's logs. Two causes are common. The first is a bad `TUNNEL_TOKEN`: it may be absent, past its expiry, or garbled when it was copied. The second is a firewall that stops outbound traffic from reaching the tunnel edge.

**cloudflared printed something about UDP receive buffer sizes. Is that my problem?**
No. That warning is a tuning hint for QUIC and does not report an error. If the tunnel is down, keep looking at the token and the firewall.

**The proxy says `tls handshake failed`. Who rejected whom?**
The proxy writes this line when Anthropic refuses the certificate that the proxy presents during inner TLS. Inner TLS is the second layer of a tunnel request, after the outbound connection to the edge, so attention moves from cloudflared to the certificate.

**What should I check on the certificate?**
Three things:

1. Its validity period. An expired server certificate is rejected.
2. Its Subject Alternative Name (SAN), the field that lists the hostnames a certificate covers. It must match `*.<tunnel-domain>`, where `<tunnel-domain>` is the domain assigned to the tunnel.
3. The certificate authority (CA) that signed it. That CA has to be registered with Anthropic for this particular tunnel.